To show what programmatic tool calling saves, a developer needs a baseline in which tool invocations make round trips through the model. Programmatic tool calling lets Claude write code that calls tools inside the code execution environment, and the traditional approach does without that. In the Claude Cookbook tutorial of November 24, 2025, the Python baseline begins by recording the question:

```python
messages.append({"role": "user", "content": user_message})
```

Requests to the Claude API, made with `claude-sonnet-4-6` through `client.beta.messages.create`, then repeat inside `while True`, and the value of `response.stop_reason` decides whether to run tools or return. The function that holds this loop is named `run_agent_without_ptc(user_message)`.